The Projects setting in a Claude Team or Enterprise organization affects existing work as well as new work. When Projects is off, any existing projects on the new version, which is in public beta, are read-only, with an exception for some early access users. Scheduled tasks in those projects also stop while the setting is off.